A media company with two Anthropic organizations, one for news and one for sports, hopes to point both at a single shared bucket. The storage lead also asks whether they can walk away from the bucket later if the bills grow.

With Enterprise Frontier Safeguards (EFS, in beta) on Claude Platform on AWS, keeping data in your own bucket is called customer-owned storage, and it is reversible only in part. The company can change its bucket or stop using it, but stopping removes the workspace from EFS. Using customer-owned storage can also permanently turn on Access Transparency, the record of Anthropic personnel access to the data it covers.

The shared-bucket plan should be dropped. A bucket is meant for one Anthropic organization only, so news and sports each need their own if both adopt EFS.